**Bedrock requests that go unattributed without an error**

Requests to Claude on Amazon Bedrock can miss end customer attribution without any error flagging it. One cause is placement: Bedrock ignores the `anthropic-user-profile-id` header, so a user profile ID sent only there has no effect. The SDK client built for the Claude API uses that header, which makes it the wrong client here. Bedrock takes the ID from the request body, in the top-level field `user_profile_id`. With `Converse`, that field goes inside `additionalModelRequestFields`.